The developer of a hotel booking chatbot has a new AWS KMS key and its ARN, the full AWS identifier of the key. She is signed in to the Claude Console through AWS but can't find where to enter it.

On Claude Platform on AWS, customer-managed encryption keys (CMEK) are added on the Data retention page, in the **Encryption keys** section. If that section isn't showing, select **Organization** from the dropdown menu at the top.

1. Under **Encryption keys**, click **Add key**.
2. Enter a **Display name**.
3. In **KMS key ARN**, select the key. If it isn't listed, click **Enter ARN manually** and paste the ARN.
4. Click **Add**.

Picking from the list relies on the optional permissions `kms:ListKeys` and `kms:DescribeKey`. Attaching the key to a workspace is a separate step afterward.